**Q: I'm new to Claude Managed Agents. I have an agent and an environment already. How do I get a run going from my terminal?**

Create a session with the `ant` CLI. The command is `ant beta:sessions create`, and it needs an existing agent and environment. Give the agent's ID to `--agent` and the environment's ID to `--environment-id`. This example also sets a title:

```bash
ant beta:sessions create \
  --agent agent_011CYm1BLqPXpQRk5khsSXrs \
  --environment-id env_01595EKxaaTTGwwY3kyXdtbs \
  --title "Summarization task"
```

The output includes the session's `id` and its `status`, among other fields:

```json
{
  "id": "session_01JZCh78XvmxJjiXVy3oSi7K",
  "status": "running"
}
```

Hold on to the `id`, because the commands that send messages and list events take it as `--session-id`.